**A tunnel is missing while you set up an agent**

Two things are worth checking when an MCP tunnel (research preview on Claude Platform, for private Model Context Protocol servers) doesn't appear for a Claude Managed Agents session: whether it lives in the same workspace as the session, and whether it has at least one active certificate. Tunnels that meet both conditions need no scrolling, because they come before the public connector catalog in the Claude Console's **MCP server** dropdown.